**Q: When someone joins, mutes or toggles their camera, how does the Zoom Video SDK on Windows tell me who it was and what state they're in?**

The delegate's user callbacks receive a list of users. As shown in the Zoom plugin's example in Anthropic's knowledge-work-plugins repository, `onUserJoin`, `onUserLeave`, `onUserVideoStatusChanged` and `onUserAudioStatusChanged` each get an `IVideoSDKVector<IZoomVideoSDKUser*>*`. You walk it with `GetCount()` and `GetItem(i)`, and `getUserName()` gives each person's name. Video state comes from `user->GetVideoPipe()->getVideoStatus().isOn`, and mute state comes from `user->getAudioStatus().isMuted`.

```cpp
void onUserVideoStatusChanged(IZoomVideoSDKVideoHelper* helper,
                              IVideoSDKVector<IZoomVideoSDKUser*>* userList) override {
    for (int i = 0; i < userList->GetCount(); i++) {
        IZoomVideoSDKUser* user = userList->GetItem(i);
        bool isOn = user->GetVideoPipe()->getVideoStatus().isOn;
        std::wcout << L"[EVENT] Video " << (isOn ? L"ON" : L"OFF")
                   << L": " << user->getUserName() << std::endl;
    }
}
```